**Things (AppleScript)**, a Claude Desktop Extension for the Things personal task manager, lets users create, manage and organize their tasks directly from Claude conversations. According to its Claude marketplace listing, the extension's features include creating to-dos, projects, areas and tags, as well as managing the task workflow. It works with Things through AppleScript automation.